The older the Claude Opus model an application runs on, the more work a move to Claude Fable 5.2 takes, because the extra steps accumulate. Claude Opus 4.8 has no extra-step group. Claude Opus 4.7 has one, Claude Opus 4.6 has two, and Claude Opus 4.1 has all four. Claude Opus 4.5 falls under the "4.7 or earlier", "4.6 or earlier" and "4.5 or earlier" groups. Underneath those groups is a common base: the Claude Opus 5 checklist, followed with `claude-opus-4-8` as the model ID being replaced.